The director of a literacy nonprofit added up every award on her application list and got a large, pleasing total. Her board treasurer points out that they will never win all of them and asks for a figure he can believe.

The grant options chart that Claude builds in chat on Claude.ai has that figure. A card at the top shows expected value, the one number on the chart that accounts for realism. She should read it next to the raw total: the gap between the two shows how much of her list is lottery tickets. Attaching her spreadsheet with amounts, rough success rates and deadlines ties the chart to her real pipeline. If Claude fills in the rates instead, they are less certain for foundations that don't publish them.